**Q: What comes back from Zoom's token endpoint?**

For a Zoom App, a code exchange at `https://zoom.us/oauth/token` returns JSON with five fields, as shown in the Zoom Apps SDK OAuth reference of the partner-built Zoom plugin in Anthropic's knowledge-work-plugins repository:

```json
{
  "access_token": "...",
  "token_type": "bearer",
  "refresh_token": "...",
  "expires_in": 3600,
  "scope": "zoomapp:inmeeting"
}
```

The response holds both the `access_token` and a `refresh_token` for renewing it. The `token_type` is "bearer", and `expires_in` is 3600 seconds, which is one hour. The `scope` value in this example is `zoomapp:inmeeting`, the scope for in-meeting functionality.